The `multiagent` block of an agent definition records the developer's share of control in Claude Managed Agents (beta) multiagent orchestration. You choose which approaches the agent may use: subagents (delegated helpers), dynamic workflows (background programs that run many agents) and an advisor model. You can also limit it to agents that you list. Timing belongs to the agent, which determines when to use what you allowed. Its system prompt can tell it when a workflow run is wanted.